The Express.js webhook server example in the Zoom plugin (partner-built folder of Anthropic's knowledge-work-plugins repository) starts by installing three packages:

```bash
npm install express body-parser crypto
```

Its basic server parses JSON request bodies with `app.use(express.json())`, registers a `POST /webhook` endpoint for Zoom's events, and listens on port 3000:

```javascript
app.listen(3000, () => {
  console.log('Webhook server running on port 3000');
});
```